# `"project"` in `setting_sources` and CLAUDE.md (Python Agent SDK)

The `"project"` value in the `setting_sources` list of `ClaudeAgentOptions` selects the shared project settings in `.claude/settings.json`. In the Python Agent SDK it is also the entry to include in order to load CLAUDE.md project instructions. It can stand alone or appear beside `"user"` and `"local"`.

```python
from claude_agent_sdk import ClaudeAgentOptions

options = ClaudeAgentOptions(setting_sources=["project"])
```